**Q: We run a nightly sync against the Claude Tag API. Most resources look untouched when nothing differs, but our Bundle credentials show a new `updated_at` every night. Why?**

Your sync is probably sending each credential's secret. In the Claude Tag API (beta, for Claude Enterprise organizations), a request that alters nothing normally writes nothing. There is one exception: a request that sends a credential's secret always moves that credential's `updated_at`, even when the request changes nothing else.

So a fresh timestamp on a credential doesn't prove that any value differs from before. The field is `updated_at` in JSON, `updatedAt` in the Java and PHP SDKs, and `UpdatedAt` in the C# and Go SDKs.